While debugging a hot-air balloon launch checker, a developer sees a log line containing only ` Francisc` and files a bug about truncated tool arguments from Claude Opus 5.

Nothing was truncated. In Messages API streaming, tool arguments travel as `partial_json` strings inside `input_json_delta` events, and a single fragment is not valid JSON by itself. One can be empty, and one can end mid-word. A `get_weather` call arrived in six pieces:

```text
""
"{\"location\":"
" \"San"
" Francisc"
"o,"
" CA\"}"
```

Joined in order, they form `{"location": "San Francisco, CA"}`, and the final `tool_use.input` is always an object.

The checker can accumulate the strings and parse once `content_block_stop` arrives, use a partial JSON parser such as Pydantic's, or rely on the SDK's streaming helpers. In the Python and TypeScript SDKs, those helpers also expose the parsed `input` incrementally.